**In the tools list of my Claude Managed Agents agent, I was about to paste the MCP server's full URL into the MCP tool entry. Is that how it finds the server?**

No, the reference is by name. The URL is declared once in `mcp_servers`, and the `mcp_toolset` entry in `tools` points back to it through `mcp_server_name`:

```json
"mcp_servers": [
  { "type": "url", "name": "my-tools", "url": "https://my-mcp-server.example.com/sse" }
],
"tools": [
  { "type": "mcp_toolset", "mcp_server_name": "my-tools" }
]
```

The value `my-tools` in `mcp_server_name` matches the `name` of the declared server, and that match ties the two together. Both arrays are part of the body for `POST https://api.anthropic.com/v1/agents`, a call made with the `anthropic-beta: managed-agents-2026-04-01` header.